Being an approved company was the first requirement, and having eligible customers was the second. A company that met the first could, from December 17, 2026, make an offer on Claude Platform to those of its own customers who met the second. The thing offered was Enterprise Frontier Safeguards, or EFS, and offering it in this way was in beta.